**Plugins still updating after an administrator set a key**

Plugin updates can continue in Code sessions of Claude Desktop on third-party (3P) even though `disableAutoUpdates` or `disableNonessentialTelemetry` is `true`, or `userPluginMarketplacesEnabled` is `false`. One explanation is an older session: a Code session that began before the key arrived on the device isn't covered by it. The other explanation is a user override. Users are able to re-enable the updates from their own Claude Code settings, and the setting that does so is `FORCE_AUTOUPDATE_PLUGINS`.